To decide how tool execution is permitted in an agent built on the Python Agent SDK, a developer chooses one of six strings: `"default"`, `"acceptEdits"`, `"plan"`, `"dontAsk"`, `"bypassPermissions"` or `"auto"`. The chosen string goes in the `permission_mode` option of `ClaudeAgentOptions`, the configuration object passed to `query()`:

```python
from claude_agent_sdk import ClaudeAgentOptions

options = ClaudeAgentOptions(permission_mode="plan")
```

In the `claude-agent-sdk` package, these six values together make up the `Literal` type called `PermissionMode`.